**Telling file metadata errors apart**

A client that needs to distinguish `organization_on_hold` from `cmek_key_disabled` after a failed file metadata request cannot rely on the HTTP status, because both codes come with status 400. It has to read the response body: open `error`, then `details`, then `error_code`. For Get File Metadata, the Claude API's beta endpoint at `GET /v1/files/{file_id}`, that location is written `error.details.error_code`.